**`base-action/` in claude-code-action**

`base-action/` is a directory in the anthropics/claude-code-action repository whose functions execute Claude for Claude Code Action. It is also published standalone under the name `@anthropic-ai/claude-code-base-action`, and the repository's CLAUDE.md tells contributors: "Don't break its public API." For configuration, `base-action/` reads environment variables with the `INPUT_` prefix, which `action.yml` sets. It does not read action inputs directly.